**Q: We just got Claude Code for the team. Once the design is signed off, should I paste it in and tell Claude to start coding?**

Start by planning instead. Claude Academy's AI-native SDLC playbook, a guide to running the software development lifecycle with Claude, recommends Claude Code plan mode as the default way to open a session. In plan mode Claude can read the codebase without changing anything. Give it the approved `spec.md`, the specification that comes out of the playbook's Stage 2: Design, and let Claude interview you about the change. Answer its questions, correct what it gets wrong, and keep revising the plan until you are happy with it. Implementation begins after you accept the plan.